Experimental features and new model capabilities can be used on Claude Platform ahead of their arrival in the standard API, provided the request opts in to them. Keep-tail compaction, which summarizes older turns and retains recent ones word for word, is such a feature: its requests on the Claude API carry the value `compact-2026-09-04`. The opt-in mechanism is called a beta header.